**I figured the Message Batches API had nothing to do with reliability. Why would someone recommend it for long Claude requests?**

Because it changes what your network has to do. A regular long-running Claude API request depends on one connection staying up until the response arrives. Networks differ in how reliable they are, and some drop idle connections, which can leave you with a failure or timeout and no response from Anthropic.

With the Message Batches API, you poll for results: your code checks back for them, and no uninterrupted network connection is required. That helps you manage the risk of network issues. It is one of two options to consider for long-running requests, especially those over 10 minutes; the other is the streaming Messages API.